**Q: So here's a head-scratcher! Our old one-line prompt loses badly overall to the new one on our Claude API eval, except on case 41, where the old one passes and the new one fails. Did we regress?**

Possibly, but suspect case 41 first. An item where a clearly weaker variant outscores a clearly stronger one is called an inverted item, and it is far more often produced by a bug in the case or the grader than by a real inversion. Read the prompt, the reference answer and both outputs, and check how the grader reached each verdict. Inverted items work as a smoke test for the whole eval: they point to places that deserve a close look.